Safety documentation, setup steps, and source code for building shopping and merchant agents on Claude all sit at github.com/anthropics/commerce-agents. A developer will find both agents already working on Claude Managed Agents, the Claude Agent SDK, and the Messages API. There are also entertainment, telecom, travel, and retail examples that can be run, plus a plugin for Claude Code that scaffolds the design on top of the developer's own systems. Together these pieces make up the open-source blueprint named Claude for commerce.